A weekly housekeeping script at a beekeeping-supplies shop deletes any database whose name has an extra suffix. The shop's ordering assistant runs on self-hosted Claude Managed Agents, and the developer wonders whether that rule is safe.

The rule is too broad, because two suffixes appear and they mean different things. A name ending in `_restored` belongs to the temporary database that you load a backup into when you test it. You drop that one as soon as the test ends. A name ending in `_upgraded` is what a real restore leaves behind, and it still holds whatever clients wrote between the backup and the restore. Dropping it is permanent.

Take `_upgraded` out of the script's reach, and delete that database by hand only once you're sure that nobody needs its records.